When the chat controller is unavailable in a Windows app built on the Zoom Meeting SDK, the meeting state is worth checking. "Chat controller unavailable" heads the list of common pitfalls in the chat example of the partner-built Zoom plugin, from Anthropic's knowledge-work-plugins repository, and the stated requirement is that the app must be in a meeting. The status value for that state is `MEETING_STATUS_INMEETING`.

```cpp
g_chatController = meetingService->GetMeetingChatController();
if (!g_chatController) {
    std::cerr << "Failed to get chat controller" << std::endl;
    return;
}
```